**A shared Claude Science chat is view-only, so my teammates can't get at my attached files or code, can they?**

They can. When you share a Claude Science chat with teammates in your Team or Enterprise organization, treat the files you attached as shared with them too. A teammate who continues the chat in their own chat keeps a copy of its messages and files.

Code can be visible as well. The **Details** of a result, such as a figure or table, can give teammates the names of that result's data files and the code Claude ran in the chat, including any keys or passwords typed into it. Before you select **Share**, review what you attached and whether any credentials were entered in the chat.